**Q: I pushed `enforceAnthropicSignIn` through server-managed settings and nothing changed. Where is it supposed to go?**

Claude Code ignores `enforceAnthropicSignIn` in server-managed settings, and also in the HKCU registry and in policy helper output. This managed-only key, which requires a claude.ai login on Anthropic's API or an Enterprise Admin Console sign-in (v2.1.329 or later), belongs in a managed settings file, where it applies even beneath server-managed settings. If the machine also has an MDM policy, set it in the MDM policy.

Here it is in `managed-settings.json`, next to `forceLoginOrgUUID`:

```json
{
  "forceLoginOrgUUID": "xxxxxxxx-xxxx-xxxx-xxxx-xxxxxxxxxxxx",
  "enforceAnthropicSignIn": true
}
```